A cost model that assumes one tenth of base input for rereading stored prompt tokens overestimates several Claude models. Claude Opus 5.5 and Opus 5.6 charge 0.05x ($0.20 per million tokens), as do Claude Sonnet 5.5 and Sonnet 5.6 ($0.10 per million). The rate falls to 0.025x on Claude Fable 5.1 and Mythos 5.1 ($0.25 per million) and on Claude Fable 5.2 and Mythos 5.2 ($0.20 per million). The 0.1x figure is right only for the remaining models. The charge in question is the cache hit price of prompt caching.